One integration at a museum gift shop, a product-description writer, has its own API key and workspace in a Claude Console organization. The developer wants that key's tokens for one week, separated by service tier, without the rest of the organization's traffic.

Filter and group with the Usage and Cost Analytics API (beta), using an Admin API credential and the Python SDK:

```python
client = anthropic.Anthropic()

rows = client.beta.organization.analytics.usage.list(
    starting_at="2026-09-01T00:00:00Z",
    ending_at="2026-09-08T00:00:00Z",
    workspace_ids=["wrkspc_01JwQvzr7rXLA5AGx3HKfFUJ"],
    api_key_ids=["apikey_01Rj2N8SVvo6BePZj99NhmiT"],
    group_by=["service_tier"],
)

for row in rows:
    print(f"{row.group.service_tier}: {row.usage.total_tokens}")
```

Different filters combine with AND, so only that key's requests in that workspace count. The response has one row per tier, each covering the whole week. Real `wrkspc_...` and `apikey_...` IDs come from the List Workspaces and List API Keys endpoints or the Claude Console.